# Troubleshooting: webhook and project tag key calls in the Anthropic Rust SDK

These entries concern beta resources under `client.beta().organization()`.

**A helper written for retrieved webhook endpoints rejects a newly created one.**
The types differ. `webhooks().create(WebhookCreateParams)` sends `POST /v1/organizations/webhooks` and returns `BetaNewOrganizationWebhookEndpoint`. The type `BetaOrganizationWebhookEndpoint` comes from `retrieve(WebhookRetrieveParams)` (`GET`) and `update(WebhookUpdateParams)` (`POST`), both on `/v1/organizations/webhooks/{webhook_endpoint_id}`. Handle the `create` result separately, or call `retrieve` to get the type that the helper expects.

**It is unclear which method regenerates a webhook signing secret.**
The operation has a dedicated method:

```rust
// params: WebhookRegenerateSigningSecretParams
let secret = client.beta().organization().webhooks()
    .regenerate_signing_secret(params).await;
```

It sends `POST /v1/organizations/webhooks/{webhook_endpoint_id}/regenerate_signing_secret`, and the type it returns is `BetaOrganizationWebhookEndpointSigningSecret`.

**A guessed method name is not found on `webhooks()`.**
Organization webhook endpoints live under `/v1/organizations/webhooks` and have exactly six methods. They are `create`, `retrieve`, `update`, `list`, `delete` and `regenerate_signing_secret`.

**No write method appears on `apps().project_tag_keys()`.**
That resource only reads. `retrieve(ProjectTagKeyRetrieveParams)` calls `GET /v1/organizations/apps/project_tag_keys/{project_tag_key_id}` and returns `BetaProjectTagKey`. `list(ProjectTagKeyListParams)` calls `GET /v1/organizations/apps/project_tag_keys` and returns `Page<BetaProjectTagKey>`. The create, update and delete methods that `webhooks()` has do not carry over to project tag keys.